**I assumed MCP tools and built-in tools share one config schema in Managed Agents. Do they?**

Only in part. Both use the `default_config` and `configs` pattern in Claude Managed Agents (beta), but entries for Model Context Protocol (MCP) tools are narrower in two ways. First, an MCP entry in `configs` takes no `type` field, unlike entries in the built-in agent toolset. Second, the web settings available on the built-in `web_search` and `web_fetch` tools don't apply to MCP tools.

An MCP entry accepts just `name`, `enabled` and `permission_policy`, for example:

```json
{ "name": "list_issues", "enabled": true }
```